**`inferenceGatewayOidcAuthFlow` and `inferenceGatewayOidc` are deprecated**

`inferenceGatewayOidcAuthFlow` and `inferenceGatewayOidc`, two gateway sign-in keys in Claude Desktop on third-party (3P), are deprecated. Replace `inferenceGatewayOidcAuthFlow` with `inferenceIdpAuthFlow` together with `inferenceIdpOidc`. Replace `inferenceGatewayOidc` with `inferenceIdpOidc` plus `inferenceCredentialKind: "external-idp"`. Make the change once every desktop in the fleet runs a release that reads the new keys. Both original keys keep working, and no end date has been set.